Midway through the semester, a student wants to add this week's Civil Procedure material to cards she made in September, and she does not want to explain her schedule again or start from zero. The flashcards skill in the law-student plugin (anthropics/claude-for-legal) loads context before it does anything else. It first reads her profile for current classes, weak subjects and outline locations:

```
~/.claude/plugins/config/claude-for-legal/law-student/CLAUDE.md
```

It then loads the subject's existing deck, if there is one, so that the build is incremental:

```
~/.claude/plugins/config/claude-for-legal/law-student/flashcards/[subject]/cards.md
```

Finally, it takes in any material she supplies herself, such as an outline path, notes or a casebook excerpt. Together these inputs let new cards extend the September deck.